A refused update leaves a Claude API telemetry destination (the OTLP endpoint that receives spans) holding its previous header credentials. Spans continue to go out with those credentials, and deliveries fail as soon as the observability platform revokes them. Refusal is the expected result when the rotating job authenticates with an API key, because a Console Admin API key never works for destination changes and other API keys are rejected by default. The credential to give that job is an `org:admin` token for a service account with the admin role.